Luis, a technical writer polishing his team's Python project page, turned a bare marker line into a tidy sentence ending "mcp-name: io.github.username/database-query-mcp." After that edit, the ownership check for the listing stopped passing, even though the name is spelled correctly.

The final period is the culprit. When the MCP Registry (in preview) verifies a PyPI or NuGet package, the `mcp-name:` token in the README must be followed by a boundary: a newline, whitespace, an HTML tag, or the comment close `-->`. A character stuck directly to the end, like that period, prevents the match. Luis can give the token its own line or wrap it in a comment:

```markdown
<!-- mcp-name: io.github.username/database-query-mcp -->
```

The same rule holds for a NuGet README, where `…/azure-devops-mcp.` would fail in the same way.